At a marina's boat rental service, a developer tags each request in a bulk Claude job with a boat's registry code, so that the generated descriptions can be matched up later. The array key was typed from habit as `customId`, and the outgoing requests turn out to lack their identifier.

The spelling is the cause. In the Claude PHP SDK's Message Batches API, a request's ID key works when written as `customID` or as `custom_id`. The third spelling, `customId`, is sent out exactly as written, so that request carries no `custom_id`.

```php
['customID'  => 'boat-17', 'params' => [...]],  // works
['custom_id' => 'boat-18', 'params' => [...]],  // works
['customId'  => 'boat-19', 'params' => [...]],  // request has no custom_id
```

Changing the lowercase `d` to a capital one repairs the array passed to `$client->messages->batches->create(requests: ...)`. The ID matters afterwards too, since batch results are matched to requests through `$entry->customID`.